**Beyond making new decks, what else can the Pitch plugin do?**

Four more things, by the account of Pitch's listing in the Claude marketplace. You can search the decks you already have and reuse their content. You can organize your workspace. You can set up share links for your presentations, and you can track engagement. These sit alongside the plugin's ability to build on-brand presentations directly from Claude, and they match its tagline about creating, editing and sharing presentations and then seeing who engaged with them.